**Since `httpx2` is a fork, it continues the `httpx` version numbers, doesn't it? I'd like to reuse our existing lower bound.**

No, the two packages are numbered separately. `httpx2`, the maintained fork of `httpx` that the `anthropic` Python SDK 1.x depends on, has its own version line beginning at 2.0. A specifier copied from an old `httpx` pin, `>=0.27` for instance, is wrong for it. When your project imports `httpx2` directly and so declares it, write:

```
httpx2>=2.0
```

The alternative is to match the version that `anthropic` resolved in your environment. To see which releases have been published, run:

```
pip index versions httpx2
```